**Q: What did Firecrawl say it would do next with Claude Tag?**

At the time of Anthropic's case study, Firecrawl's team was building more systematic pull request testing as its next step with Claude Tag, Anthropic's agent for team channels.

Eric Ciarla, Firecrawl's cofounder and Chief Growth Officer, also stated a broader wish: “I would like to extend the workflows that help across the company, from gathering research to preparing launch material and answering questions about our data.” He framed that as something he would like to do, not as finished work. Firecrawl's rollout had begun in its support and engineering channels and in the channel for Firebrain, its internal collection of company knowledge, skills and tools.